The automatic "> Render" toggle in the full `/claude-api hillclimb` eval viewer applies to fenced blocks tagged `html`, `svg` or `json` inside an assistant turn's `content`. The runner writes no extra code to get it. There is one exception: when the same turn also has `attachments`, the viewer suppresses the toggle for fenced blocks in that turn's text, under the rule of one slot per artifact. An attached output from the Claude app therefore goes in `attachments` once, and the response text remains plain source.